**Logged in to Claude Code fine, then immediately got 400 "organization disabled". I definitely have access. What gives?**

A stray `ANTHROPIC_API_KEY` environment variable is overriding your login, so Claude Code is authenticating with that variable instead of the account you just signed in with. The fix has three parts: unset the variable, remove it from your shell profile so that it doesn't come back, and restart.

To check the result, run this inside Claude Code:

```
/status
```

It confirms which authentication is active. Don't confuse this error with a 403 Forbidden after login, which has different causes: either your admin hasn't enabled Claude Code for the workspace, or a corporate proxy is interfering.